Three Claude Managed Agents events are sent from the terminal view of `ant beta:sessions connect` (`ant` CLI 1.32.0 or later), each tied to an action:

| Event | Sent when you |
| --- | --- |
| `user.message` | press Enter on typed input |
| `user.interrupt` | press Esc while the agent is running |
| `user.tool_confirmation` | answer a tool approval prompt |

Because Enter sends, line breaks use other keys. Alt+Enter or Ctrl+J starts a new line within the message you are composing.